A "typical-task" figure in Anthropic's Claude Opus 5.5 elapsed-time results is the median, taken over tasks, of each task's ratio between two configurations, such as with and without the time-matters sentence and clock. Time appears as a ratio because tool speed sets part of an attempt's wall-clock time, and a developer's tools on the Claude API will run at a different speed. One caveat applies: an Anthropic-internal safety check, absent from customer requests, added time to each request and probably makes the savings on the DRACO research benchmark look slightly larger.